`aws-external-anthropic:CreateInference` is the IAM action that a principal needs on its workspace in order to call the Claude Platform on AWS API. It is not sufficient alone: the principal must also be allowed two AWS STS actions, `sts:GetWebIdentityToken` and `sts:TagGetWebIdentityToken`. When a request fails with a 403 `permission_error` that mentions one of those STS actions, grant both of them to the IAM principal identified in the message.